Before a streaming TV campaign goes live or spends money through Claude, the user is always asked for approval when the action is publishing, resuming a campaign or changing its budget. A newly created campaign starts out saved as a draft. Claude's view is also limited to those advertisers the user's own Vibe login has access to. These assurances are stated by Vibe.co, the self-serve streaming TV platform, in its listing on the Claude marketplace.